Answers from a sailing club's assistant arrive slowly. To report recent harbour news, it takes control of a desktop, launches a browser, types a query and looks at the screen after each round of clicks. The developer chose desktop control because it can do nearly anything.

Computer use (`computer_toolset_20260801`) is the most general tool option on Claude Platform and also the slowest, because Claude typically needs a fresh screenshot after each batch of actions. Prefer narrower tools when they cover the use case, and keep computer use for when nothing else fits. Finding and reading news pages is covered by web search and web fetch:

```json
{
  "tools": [
    { "type": "web_search_20260209", "name": "web_search" },
    { "type": "web_fetch_20260209", "name": "web_fetch" }
  ]
}
```

For interactive work that stays inside a web browser, the browser use tool is the closer fit.